**Q: I wrote my own upload script for a Cardputer. The files land on the device, I toggle DTR/RTS to reboot, and the old code is still running. What's going on?**

The reboot never happened. According to the m5-onboard skill in Anthropic's cwc-makers plugin, the hard-reset pulse (DTR=False, RTS=True, 100ms, RTS=False) works only on devices with a UART bridge. On native-USB ESP32-S3 boards such as the Cardputer, the DTR/RTS lines aren't wired to EN/GPIO0, so the pulse is a silent no-op. The new files are on disk while the old code keeps running.

For post-install reboots on those boards, use:

```
mpy_repl.repl_reset()
```

It sends `machine.reset()` through the MicroPython REPL. The skill's `install_apps.py` already reboots this way.